**Can my Claude Console organization use the Plugins API?**

*We build on Claude Platform and manage everything in the Claude Console. I'd like to call `GET /v1/organizations/plugins/{plugin_id}/shares`. Is it open to us?*

It isn't. The Claude Plugins API, including that List Plugin Shares endpoint, is available only to Claude Enterprise organizations. Claude Platform (Claude Console) organizations can't use it.

A second exclusion matters even on Claude Enterprise: organizations with HIPAA readiness enabled don't have the Plugins API either. To call the endpoint, then, the organization has to be on Claude Enterprise and have HIPAA readiness off. When a parent-wide key points `organization_id` at a child organization where the Plugins API is not available, the request returns 404.